**Q: Our disclosure covers a new way of composing training data for an ML model. How will `/ip-legal:invention-intake` treat that on detectability, and who ends up deciding?**

It will likely draw a 🔴 low-detectability flag. The skill, part of Anthropic's claude-for-legal ip-legal plugin, lists ML training data composition or training technique as visible only through fine-grained probing, if at all. Its other low-detectability flags are server-side algorithms with no observable output pattern, internal manufacturing processes, and data-pipeline or analytics methods run inside a competitor's infrastructure. These are flagged for the patent-vs-trade-secret decision, where the question is "should we patent it if we could" rather than whether it is patentable. Claude routes the matter to whoever the practice profile, the plugin's record of your IP setup, names as owning trade-secret classification.